Priya had just joined a logistics startup as its first marketing hire. What she inherited was an old style guide, a stack of sales call transcripts, and some notes she had typed up after talking to the founders. She wanted one set of writing rules that an AI model could actually follow.

The Brand Voice plugin, built by Tribe AI for Claude Cowork, has a command for this. `/brand-voice:generate-guidelines` produces comprehensive, LLM-ready brand voice guidelines, meaning guidelines written for a language model to apply. It accepts brand documents, conversation transcripts, a discovery report from `/brand-voice:discover-brand`, direct input, or any mix of these. Its argument is the sources themselves: documents, transcripts, or a description of what she has.

```
/brand-voice:generate-guidelines our style guide, sales call transcripts, and my notes from the founders
```